Information theft, malicious web content, and attacks or accidents on the system itself are all possible when Claude operates a desktop, more so once the internet is involved. Each has a matching safeguard: keep account logins and other sensitive data away from the model, restrict internet access to allowlisted domains, and use a minimally privileged container or virtual machine dedicated to the job. These are recommended precautions for Claude's computer use tool, whose risks differ from those of standard API features.